A team that runs an MCP tunnel for Claude Enterprise with Docker Compose has to set up its own renewal schedule for one credential, whereas a team using Helm gets that schedule from the chart. The credential is valid for 90 days if the tunnel stack's setup component created it, and its purpose is to tell Anthropic which proxy is yours. It is called the server certificate.